**One of my agents was archived, and now it doesn't show up when I call `GET /v1/agents`. I assumed that call returned every agent. What am I missing?**

The default listing excludes archived agents. On the List Agents endpoint of the Claude API's Managed Agents beta, the optional boolean query parameter `include_archived` decides whether they appear, and it defaults to false. Set it to true to get archived agents in the results:

```bash
curl "https://api.anthropic.com/v1/agents?include_archived=true" \
    -H 'anthropic-version: 2026-10-21' \
    -H 'anthropic-beta: managed-agents-2026-04-01' \
    -H "Authorization: Bearer $ANTHROPIC_API_KEY"
```

A request that omits `include_archived`, or sets it to false, leaves archived agents out.